A solo developer's recipe app was mentioned in a popular newsletter, and pages have started loading slowly. He needs to see what is going wrong, check whether his last release caused it, and give the app more capacity before visitors leave.

Railway, a cloud provider featured in the Claude Marketplace, puts observing and scaling together. It shows logs, metrics and deploy history in one place, so he could read the errors, look at the metrics and compare them with the timing of recent deploys without switching tools. Railway then offers two ways to scale as traffic grows. He can add replicas, meaning more running copies of the service, or he can raise the CPU and memory that the service has available.